"My blender arrived cracked, I'm furious, and I want a new one." A kitchenware shop's developer sees that this message could count as a complaint or as an exchange, yet each ticket can sit in only one queue.

Anthropic's example ticket routing prompt for the Claude API handles this by listing the valid intent categories explicitly inside `<intents>` tags and limiting Claude to a single choice:

```
<intents>
<intent>Support, Feedback, Complaint</intent>
<intent>Order Tracking</intent>
<intent>Refund/Exchange</intent>
</intents>

A request may have ONLY ONE applicable intent. Only include the intent that is most applicable to the request.
```

The list holds three labels, since `Support, Feedback, Complaint` is one category despite its commas. With this wording in the shop's prompt, Claude is asked to pick the single intent that applies most to the blender message.